A logistics company buys its Claude access through Amazon Bedrock and writes its backend in Go. Tomás, the platform engineer, has been asked whether the team can run Anthropic's Claude Managed Agents there without leaving the SDK it already uses, and his pinned dependency dates from late November 2026.

He needs a newer version. The Anthropic Go SDK (anthropic-sdk-go) added support for Claude Managed Agents on Amazon Bedrock in version 2.17.0, released on 2026-12-01. His November pin predates that, since the last November release was 2.16.0 on 2026-11-30. Moving to 2.17.0 or later is the first step. The same release also added the `storage_not_ready` error code, so Tomás can include that exact string when he reviews the service's error handling during the upgrade.